At a museum, communications officer Luis announces each new exhibition in several places: a press release, a newsletter, social posts and a page on the website. His workaround is to write one long text and chop it up by hand, so the social posts read like press releases and nothing is tuned for search.

The /draft-content skill in the Marketing plugin for Claude addresses this. It drafts blog posts, social media, email newsletters, landing pages, press releases and case studies, applies channel-specific formatting, and gives SEO (search engine optimization) recommendations. Luis adds the Marketing plugin, opens /draft-content in Claude Cowork, and has it write from his exhibition brief while holding the museum's voice guide. Where an admin manages plugins, the plugin might not be available yet, and a plain prompt listing the assets works without it.